# The life of a task in Zoom's task-manager-sample

task-manager-sample (github.com/zoom/task-manager-sample) is a full-featured task management app for Zoom Team Chat. The Zoom plugin's samples reference in Anthropic's knowledge-work-plugins repository lists its features as create, read, update and delete (CRUD) of tasks, task assignment, due date tracking, status management and persistent storage, and suggests it for studying full application architecture. One task might pass through these stages.

**First, it is created.** A command starting with "create task" arrives in the `bot_notification` event.

```javascript
case 'bot_notification': {
  if (cmd.startsWith('create task')) {
    const taskData = parseTaskCommand(cmd);
    const task = await db.createTask(taskData);
    await sendTaskCreatedMessage(toJid, accountId, task);
  }
}
```

**Next, it is viewed.** From here on, the event is `interactive_message_actions`. A value beginning `view_task` triggers `db.getTask(taskId)` and `sendTaskDetails`.

**Later, it is completed.** The prefix `complete_task` leads to `db.updateTaskStatus(taskId, 'completed')` and `sendStatusUpdate`.

**Finally, it is removed.** The prefix `delete_task` leads to `db.deleteTask(taskId)` and `sendDeletionConfirmation`. All three button stages obtain the ID with `actionItem.value.split('_')[2]`.

The same reference describes where code of each kind commonly lives across the Team Chat samples. Webhook handlers sit in `routes/webhook.js`, beside `routes/oauth.js` when OAuth is needed. Helpers sit in `utils/`: `zoom-api.js` wraps the Zoom API, `auth.js` manages tokens and `validation.js` validates input. Database models belong in `models/` and frontend templates in `views/`, if applicable. The root has `server.js` (the Express app), `.env.example` and `package.json`.